`b.type == "text"` is the filter for pulling the answer out of a succeeded Claude Message Batch result in Python. A message's `content` consists of blocks, and selecting by type is the approach to use in place of grabbing whichever block comes first. Wrapped in `next()` with `""` as the default, the expression returns an empty string if the message contains no text block.

```python
for result in client.messages.batches.results(batch.id):
    if result.result.type == "succeeded":
        msg = result.result.message
        text = next((b.text for b in msg.content if b.type == "text"), "")
```